An organization can require members who sign in through SSO to complete a magic link as well, as a second factor. A switch of that requirement shows up in Claude's compliance activity feed, listed by `GET /v1/compliance/activities`, under the type `org_magic_link_second_factor_toggled`. The boolean `enabled` on the record reports the resulting setting, not the earlier one. This excerpt shows the requirement in force after the toggle:

```json
{
  "type": "org_magic_link_second_factor_toggled",
  "enabled": true
}
```